The Add Federation Rule Workspace endpoint of the Claude API (`POST /v1/organizations/federation_rules/{federation_rule_id}/workspaces`) works only inside the caller's own organization. The workload identity federation rule given as `federation_rule_id` must belong to that organization, and the workspace given as `workspace_id` in the request body must belong to it as well. One of the two being in the organization is not enough.